# Design note: the sandboxed shell's proxy behavior by operating system

Claude Desktop on 3P makes most of its network connections from three places: the app (the Claude Desktop window), the agent (the Claude Code engine run for every session in the Claude and Code tabs), and the sandboxed shell. They do not share one way of resolving the proxy, so a working sign-in says little about whether a package install will be proxied.

The shell is the isolated environment for commands that the agent runs in a task, including `curl`, `pip` and `npm`. With Unified Claude turned on, this covers a task started from the home screen.

Without proxy-related configuration, the platforms compare as follows:

| Platform | What the sandboxed shell does |
| - | - |
| macOS | Follows the OS proxy settings, including a PAC script |
| Windows | Follows the OS proxy settings, including a PAC script, but only the user's own settings |
| Linux | Receives no proxy settings, so commands connect directly |

A PAC (proxy auto-configuration) script chooses a route for each request, and on macOS and Windows the sandbox runs that evaluation itself.

Two planning consequences follow. A Windows fleet whose proxy comes from a policy for the whole PC must pin the proxy from managed configuration before the shell will use it. The keys are `egressProxyUrl` and `egressProxyPacUrl`, available in Claude Desktop 1.44121.1 or later. A Linux fleet should expect task commands to go out directly even when the app window is proxied, since pinning extends to the shell on macOS and Windows only.